**I send a "your report is ready" email on the first `session.status_idle`, and users keep getting it before any report exists. Why?**

In Claude Managed Agents, `session.status_idle` can be temporary. A session goes idle between parallel tool executions, for example, and also while it waits for you to send a `user.tool_confirmation` (your allow or deny decision on a tool call) or a `user.custom_tool_result` (the output of a tool that your client runs). Your email is probably firing on one of those.

Read `stop_reason.type` on the event to learn what the idle means. With `requires_action`, the agent is waiting on your client, so keep consuming events. Send the email on `end_turn`, which marks normal completion; `retries_exhausted` and `budget_reached` end the loop too, but they signal a failure and a spend-cap pause.